**Core code directories in commerce-agents**

Three directories hold the shared and core code of anthropics/commerce-agents, the reference repository for a shopping agent and a merchant agent on Claude. `commerce-common/commerce_common/` contains what both roles share, and its `__init__` lists the modules. `shopping-agent/core/shopping_agent/` contains types, `StorefrontBackend`, config, the prompt, `tools/`, gates, enrichment and the executor. `merchant-agent/core/merchant_agent/` contains the merchant equivalents of those parts and adds two files, `changes.py` and `analysis.py`.